**Changing spawn mode on a running Remote Control server**

To move a running Claude Code Remote Control server between its `same-dir` and `worktree` spawn modes, first check that the project is a git repository or that a `WorktreeCreate` hook exists, because switching needs one of the two. With that in place, go to the terminal running `claude remote-control` and press `w`. The server changes to whichever of the two modes it wasn't using, and the new mode is remembered for the project.